`cache_creation_input_tokens` (tokens written to the cache) and `cache_read_input_tokens` (tokens retrieved from it) are the Claude API's prompt caching usage fields, and their spelling changes in some SDK languages. Java and PHP use `cacheCreationInputTokens` and `cacheReadInputTokens`. C# and Go capitalize the first letter, giving `CacheCreationInputTokens` and `CacheReadInputTokens`.